**Q: Where do engineers fit in Anthropic's operating model for investment firms, and who decides what gets released?**

Anthropic's guide "The AI investment firm" puts engineering, data, and security together as one back-office seat. Four kinds of work go to Claude at that seat: migrations, tests, code review and alert triage. The decision about what ships stays with the team, and architecture stays with it as well. So although the guide has Claude reviewing code and taking on tests, it leaves the choice of what ships to people, in keeping with its view that people should focus on decision-making and work that requires judgment.